**MCP extensions are opt-in**

Extensions to the Model Context Protocol (MCP) are opt-in, and none of them is ever active by default. This rule covers the OAuth Client Credentials extension (`io.modelcontextprotocol/oauth-client-credentials`), which adds the OAuth 2.0 client credentials flow so that automated systems can connect to MCP servers without interactive user authorization. A developer who wants that flow has to opt in to it. Client support for the extension also varies, which is a separate point to confirm.